**Get Spend Limit Increase Request**

Get Spend Limit Increase Request is the Claude API's beta organization endpoint for retrieving one spend limit increase request. It is a `GET` call whose path ends in the `spend_limit_increase_request_id` of the request to retrieve. It differs from the List Spend Limit Increase Requests endpoint, which covers an organization's requests in general, by returning only the request that the ID names.

```
GET /v1/organizations/spend_limit_increase_requests/{spend_limit_increase_request_id}
```